**Q: I've got several small control findings, none serious alone. I believe they can still add up to a significant deficiency. True?**

True. The audit-support skill in Anthropic's finance plugin lists four indicators of a significant deficiency in SOX control testing, and one is a combination of individually minor deficiencies that together represent a significant concern. The other three are:

- The deficiency could result in a misstatement that is more than inconsequential but less than material.
- The likelihood of a material misstatement is more than remote, but less than reasonably possible.
- The control is a key control, and compensating controls do not fully mitigate the deficiency.

The skill notes that significance is context-specific and ultimately assessed by auditors, and it does not provide audit advice.